**Adding a local MCP server in Claude Code: which `--transport` value, and what's the bare `--` for?**

Leave `--transport` out. Local Model Context Protocol (MCP) servers, the ones Claude Code starts as a subprocess on your machine, use `stdio`, and that is the default transport for `claude mcp add`.

The `--` is a separator. Everything after it is the command Claude Code runs to start the server:

```bash
claude mcp add playwright -- npx -y @playwright/mcp@latest
```

Here `playwright` is the server's name, and `npx -y @playwright/mcp@latest` is the startup command. A hosted server looks different: it takes `--transport http` and a URL, as in `claude mcp add --transport http claude-code-docs https://code.claude.com/docs/mcp`.